The Bio Research plugin for Claude is a single package built for life science researchers. It contains two kinds of components: 10 MCP (Model Context Protocol) server integrations and 6 analysis skills. Its marketplace listing describes the plugin as consolidating these pieces, so a researcher adds one plugin to Claude and gets both the server integrations and the skills.